**`javascript_exec` in the browser use tool**

`javascript_exec` is a member of `browser_toolset_20260801`, the Claude API's browser use toolset that your application runs in its own browser. It executes `text` as JavaScript in the page context and returns the value of the last expression as text. It also accepts an optional `tab_id`. The member is disabled by default and should stay disabled unless you need it. This `tools` entry enables it:

```json
{
  "type": "browser_toolset_20260801",
  "configs": { "javascript_exec": { "enabled": true } }
}
```